**Describing the result or describing the route**

Someone who wants tighter control over Claude's response can describe either the result or the way to reach it. Listing what the finished response should be like, such as a story under 1,000 words, is the approach called output quality guidelines. Laying out what Claude should do in order, such as brainstorming talents before outlining a scene, is the approach called process steps. Claude Academy's Building with the Claude API course treats these as the two main approaches to specificity in prompts.